**`webhooks->unwrap()` in the PHP SDK: which arguments, which order?**

Body first, headers second. For a Claude Managed Agents webhook, the body is the raw request content read from `php://input`, and the headers come from `getallheaders()`:

```php
$event = $client->beta->webhooks->unwrap(
    file_get_contents('php://input'),
    getallheaders(),
);
```

This beta method does the verification for you: it checks the request's signature against `ANTHROPIC_WEBHOOK_SIGNING_KEY`. A request that passes comes back as a typed event, which is what `$event` holds above. Otherwise the method throws `Anthropic\Core\Exceptions\WebhookException` in place of returning an event, so the handler should be ready to catch it.